**AWS KMS key for an EFS customer: what differs from the standard guide?**

Two things change when a platform's customer creates the key for Enterprise Frontier Safeguards (EFS) on Claude Platform. The customer follows Anthropic's AWS KMS guide for customer-managed keys, but does not limit the key to specific workspaces, and replaces the key policy's `StringEquals` block with this one:

```json
"StringEquals": {
  "kms:EncryptionContext:anthropic:org_uuid": ["<ORGANIZATION_UUID>"],
  "kms:EncryptionContext:anthropic:user_profile_id": ["<USER_PROFILE_ID>"]
}
```

Here `<ORGANIZATION_UUID>` is the platform organization that carries customer traffic, written without the `org_` prefix, and `<USER_PROFILE_ID>` is the customer's user profile ID. Once the key exists, the customer sends its ARN back to the platform company, which registers it with Anthropic.